**Prompting for resources in tasks that skip all approvals**

When a task skips all approvals (also called bypass permissions mode), Claude lists and reads a managed MCP server's resources without checking with the user. An administrator of Claude Desktop on 3P, where resource access starts at version 20.24353.0, can restore the prompt for one server. The tradeoff is more prompts overall, because Claude will then also ask ahead of each call to any of that server's tools that has no entry under its own name. The change is the value `"ask"` on the wildcard entry of the server's `toolPolicy`:

```json
"toolPolicy": { "*": "ask" }
```